**`gen_ai.operation.name` and `gen_ai.tool.name` on Claude tool spans**

`gen_ai.operation.name` is set to `execute_tool` on the OpenTelemetry tool spans that the Claude API and the Anthropic SDK emit: `anthropic.tool_use`, `anthropic.mcp_tool_use` and `anthropic.custom_tool_use`. The attribute `gen_ai.tool.name` holds the tool's name, for example `bash`. Two exceptions apply to that name. On spans emitted by the API, an MCP tool's name leaves out the name of its MCP server. On Managed Agents, when the connection to the MCP server failed, the value is the name that the model generated, and it is present only on spans with Full content.